**Q: Any command-line way to call and test an MCP interceptor?**

One is planned. CLI tooling for interceptor invocation and testing is among the success criteria that the Model Context Protocol (MCP) Interceptors Working Group set in its charter of 2026-04-21. An interceptor is the new MCP primitive that the group is defining: either a validator, which inspects an operation and returns pass or fail, or a mutator, which transforms a context payload. The charter's work items include a CLI client for invoking and testing them, and its status there was Ideating, with no target date and the champion listed as TBD. The group's experimental extension repository is `modelcontextprotocol/experimental-ext-interceptors` on GitHub.